Adding contacts to your own account, or to an end customer that already exists, is done in the Zoom Commerce API with `POST /commerce/account/{accountKey}/contacts`, whose operation ID is `addAccountContact`. Creating the end customer account itself uses `POST /commerce/account`, operation ID `createAccount`. The Commerce reference of the Zoom plugin in anthropics/knowledge-work-plugins files both under the Account Management tag.